**Attestation end dates keep approaching during a support wait**

The end date of an attestation on claude.ai's Security posture page is not paused while you wait for an answer about a comment-related refusal, meaning a save blocked with a message about the comment. When the date arrives, the attestation ends. Anthropic continues to store the ended attestation together with its comment. The refusal is unaffected by the date and remains in place afterward.